**Q: Just checking: for user templates in Zoom Contact Center, getting one template and listing all of them share a scope, don't they?**

Yes. Both "Get a user template" and "List user templates" use `contact_center:read:user_templates:admin`, according to `granular-scopes.md`, the OAuth scope reference in the Zoom plugin from Anthropic's knowledge-work-plugins repository. The other three template endpoints in the Contact Center Users API each have their own scope. Creating a user template needs `contact_center:write:user_templates:admin`, updating one needs `contact_center:update:user_templates:admin`, and deleting one needs `contact_center:delete:user_templates:admin`. That makes four scopes for five endpoints, and all four spell the resource name in the plural, `user_templates`.